**A six-event fixture for testing a citation stream parser**

To exercise a parser for streamed Claude API citations, a developer needs a message that opens, starts one block, sends some text, sends a citation, ends the block and closes. The abbreviated example below does that, with all four block events sharing `index` 0.

```sse
event: message_start
data: {"type": "message_start", ...}

event: content_block_start
data: {"type": "content_block_start", "index": 0, ...}

event: content_block_delta
data: {"type": "content_block_delta", "index": 0,
       "delta": {"type": "text_delta", "text": "According to..."}}

event: content_block_delta
data: {"type": "content_block_delta", "index": 0,
       "delta": {"type": "citations_delta", "citation": {...}}}

event: content_block_stop
data: {"type": "content_block_stop", "index": 0}

event: message_stop
data: {"type": "message_stop"}
```

The citation is the `citations_delta`, which here follows the `text_delta` and precedes `content_block_stop`.